The product spec for a hotel concierge kiosk includes a checkbox: "skip deliberation for simple questions", such as breakfast hours or the pool's location. The kiosk runs on Claude Opus 5.5, and the developer goes looking for an off switch to wire the checkbox to.

No such switch exists on this model. Claude Opus 5.5 always uses adaptive thinking, a mode in which the model itself decides how much to think, and it can't be turned off. What the developer does control is depth, through the effort parameter. On the Claude API, effort defaults to `medium` for Claude Opus 5.5 when a request leaves it unset.

The spec item therefore becomes a choice of effort: one setting for quick lookups, another for planning a guest's three-day itinerary, with thinking active in both cases.